"Features of Claude" is a module of the Claude Academy course "Building with the Claude API". Its eight lessons are Extended thinking, Image support, PDF support, Citations, Prompt caching, Rules of prompt caching, Prompt caching in action, and Code execution and the Files API. The module ends with the "Quiz on features of Claude", which takes 5 minutes and is quiz 5 of the course's 8. The next lesson after that quiz is "Introducing MCP".